**Q: Is there anything in the Claude marketplace that helps an agent write in a particular style? I'd rather not draft all the style guidance myself.**

Yes. The Claude marketplace lists a plugin called Writing Skills, at claude.com/marketplace/plugins/writing-skills. According to its listing, it provides 16 production writing-style skills for AI agents. The set covers two kinds of style: 9 of the skills are measurable writing frameworks, such as plain language or AP journalism, and the other 7 are character voices. The skills come as SKILL.md files, which the listing describes as portable. So the format you would be working with is a collection of SKILL.md files.